**Q: C# Foundry client, OpenTelemetry tracing. How do I turn it off?**

There are two switches, both introduced when version 0.8.0 of `Anthropic.Foundry` (the Foundry package of the Anthropic C# SDK) added native OpenTelemetry tracing on 2026-10-14. In code, initialize the client with this setting:

```csharp
OpenTelemetry = false
```

Outside the code, set this instead:

```
ANTHROPIC_OPEN_TELEMETRY=false
```

Either one disabled tracing as of 0.8.0, and you don't need both. The first suits a client that should never trace, while the second lets you disable tracing without editing how the client is constructed.